**Error results raise in TypeScript but not in Python (Agent SDK)**

The two languages of the Claude Agent SDK treat an error result on the last response of a streaming-input session differently. TypeScript's `for await` loop over `query()` yields the result and then throws, which calls for `try`/`catch`. Python code gets the error result with nothing raised, so it learns how the response ended by reading `subtype` on the `ResultMessage`. The Python method with this behavior is `receive_response()` on a `ClaudeSDKClient`:

```python
await client.query("In one sentence, what is a prime number?")
async for message in client.receive_response():
    if isinstance(message, ResultMessage):
        print(message.subtype)
```